**I need to list our hubs in Zoom Events, see their videos, and add or remove hosts. Which endpoints cover that?**

All of that falls under the Hubs tag, which has five operations in the Events reference of the partner-built Zoom plugin (Anthropic's knowledge-work-plugins repository):

```
GET    /zoom_events/hubs                             getHubList
GET    /zoom_events/hubs/{hubId}/videos              ListHubVideos
GET    /zoom_events/hubs/{hubId}/hosts               gethubhostList
POST   /zoom_events/hubs/{hubId}/hosts               createHubHost
DELETE /zoom_events/hubs/{hubId}/hosts/{hostUserId}  deleteHubHost
```

`getHubList` lists hubs and `ListHubVideos` lists one hub's videos. For hosts, `gethubhostList` lists them and `createHubHost` creates a new one on the same path. Removing a host with `deleteHubHost` requires both the `{hubId}` and the `{hostUserId}`.